**Worked example: tracing a cache miss in a long prompt with Claude API cache diagnostics**

Consider a developer whose application sends Messages requests to the Claude API. Each request has a long system prompt, a set of tools, and a growing list of messages. On one turn the request misses the prompt cache, the mechanism that reuses prompt content from an earlier request. Several parts of the request could be responsible, and the developer wants to know which.

The developer turns to cache diagnostics, a feature that Anthropic released in public beta. Two things go on the Messages request. One is the parameter `diagnostics.previous_message_id`. The other is the `cache-diagnosis-2026-04-07` header, which has to be sent because the feature is a public beta.

The API now reports a `cache_miss_reason`. This value shows which element changed from the previous turn: the model, the system prompt, the tools, or the messages. Suppose that in this case it indicates the tools. The developer can then compare the tools sent on the two turns instead of rereading the whole system prompt in search of a difference.

Alongside the reason, cache diagnostics reports how many tokens missed the cache, tokens being the units in which prompt text is counted. The developer therefore learns both what kind of change occurred and how much of the prompt missed the cache. According to Anthropic, the token count means that finding the cause of a miss in a long prompt is not guesswork.